**Decision guide: rename a chat, delete it, or delete the Claude account**

On Claude's consumer products, such as Claude Free and Claude Pro, the right action depends on how much you want to change.

**You want to keep a conversation under a different title.** Choose "Rename." On the web at claude.ai, find the conversation in the left sidebar or at claude.ai/recents, the recent chats page that shows your full chat history. Hover over it, click the "⋮" button on the right side, and select "Rename." In Claude for Android, with the conversation open, tap the "⋮" menu in the top right and tap "Rename."

**You want one conversation gone.** Those same two menus hold "Delete." On both claude.ai and Claude for Android, a confirmation prompt follows, and you choose "Delete" once more to complete the action.

**You want to remove Claude Duet data.** Deleting conversations is a different process. Claude Duet has its own way to delete data, so use that.

**You want to remove everything associated with your Claude account.** Delete the account, which deletes all of the data associated with it. Treat this choice differently from the others, because account deletion is permanent. You won't be able to get back the account or its conversation data afterward. If the aim is only to tidy a chat list, renaming or deleting individual conversations is the fitting action.